**Choosing which Claude model an Agent SDK agent uses**

A developer deciding which Claude model should power an agent picks from four strings shown in the Claude Agent SDK's Hello World example for TypeScript: `"opus"`, `"sonnet"`, `"haiku"` or `"inherit"`. The chosen string goes into the configuration object that accompanies the prompt in a `query()` call:

```typescript
options: {
  model: "opus"
}
```

The name of the query option that carries this choice is `model`.